**Which Kubernetes objects does Claude apps gateway need on GKE?**

*We're writing manifests to run Claude apps gateway on GKE for our Claude Code users. What resources do we create, and which settings matter?*

The Google Cloud example uses a standard Deployment, a Service, and an internal Ingress of class `gce-internal`. Three settings are specific to this setup:

- Set `serviceAccountName: gateway`, the Kubernetes service account bound through Workload Identity to the `claude-gateway` Google service account.
- Use the Secret Manager CSI driver to mount secrets as files at `/secrets`. The gateway's config, `gateway.yaml`, then references them in the form `${file:/secrets/jwt-secret}`.
- Point the readiness probe at `GET /readyz`.

The internal Ingress also needs a proxy-only subnet and a firewall rule allowing it to reach port `8080` on the pods. Treat this layout as a working example for customer-managed infrastructure, not a supported production deployment.